**House settings behind an outside counsel status email**

Who signs a status request to an outside firm, how often budget is raised and how the subject reads are all department choices stored in the litigation-legal plugin's `CLAUDE.md`. Its signer default for outside counsel directives provides name, role and contact. Its budget posture sets a monthly, quarterly or on-request rhythm. Its directive style holds the subject convention, and `[Matter: [matter name]] — Weekly status update` serves as the fallback subject. The skill that applies these settings is oc-status, from Anthropic's claude-for-legal repository.